**Wrong and right ways to handle OAuth `state`, compared**

The partner-built Zoom plugin in the GitHub repository anthropics/knowledge-work-plugins helps Claude users plan, build and debug Zoom integrations. Its concept page `skills/oauth/concepts/state-parameter.md` presents the `state` parameter as protection against Cross-Site Request Forgery (CSRF) in OAuth flows, and it sets common mistakes beside their corrections. Two of them follow.

**Skipping verification.** The faulty callback reads only the authorization code and trades it for a token without looking at `state`:

```javascript
app.get('/callback', async (req, res) => {
  const { code } = req.query;
  await exchangeCodeForToken(code);
});
```

The corrected handler also reads `state`, compares it with the session copy, and answers with a 403 before any exchange takes place:

```javascript
app.get('/callback', async (req, res) => {
  const { code, state } = req.query;

  if (state !== req.session.oauthState) {
    return res.status(403).send('CSRF detected');
  }

  await exchangeCodeForToken(code);
});
```

**Choosing a guessable value.** A state built from the current time is marked wrong because an attacker can predict it:

```javascript
const state = Date.now().toString();
```

The right version draws on a cryptographically random source:

```javascript
const state = crypto.randomBytes(16).toString('hex');
```

That second line is the same expression that the plugin's Node.js implementation uses in its `/auth` route, after loading the module with `const crypto = require('crypto')`. There the value is saved on the server as `req.session.oauthState`, which is the copy that the corrected callback checks against.